Samir keeps his configuration files in step across two machines with a small script of his own. Just after it runs, Claude Code in VS Code reports `Settings file is empty, and another program may still be writing it: <path>`, with the real file location in place of `<path>`.

The message says two things: the settings file currently has no content, and some other program may be partway through writing it. The first step is therefore to wait. Samir tries again in a minute.

If the same message repeats after that, he opens the file at the path shown and puts this in it:

```json
{}
```

Claude Code's recovery order in VS Code is retry first, and add `{}` to the file only when the message comes back.